**Custom network access in the Cloud environments editor**

Custom network access is an option that Claude Code 2.1.271 (September 14, 2026) added to the Cloud environments editor in the admin settings of Claude Code on the web. It offered an allowed-domains list, and that list was the same one already provided by the environment dialog on claude.ai/code.